**Q: Is there a way to change an existing API key in my Anthropic organization from a script? I'd like to edit one we already have.**

Yes. The Claude API has an Update API Key endpoint for this: `POST /v1/organizations/api_keys/{api_key_id}`. It updates an API key that already exists in your organization. You put the key's ID in the URL and send a JSON body with what you want to change, which can be the key's `name`, its `status`, or both. The endpoint is part of the beta organization API keys group of the Claude API, so treat it as a beta feature. A successful call responds with HTTP 200 and a `BetaAPIKey` object describing the key.